**Switching effort partway through a Claude Sonnet 5.6 conversation**

An application might begin a conversation with Claude Sonnet 5.6 at `low` effort and later reach a harder step where `high` seems more suitable. The reverse can happen too, with a level lowered for simple follow-up turns. Claude Platform has a beta feature for such mid-conversation changes of level, available on the platforms that support it. Its name is per-message effort.